The Claude Files API has left beta. For C# code, that means calling it through `client.Files` with no beta header at all, which requires version 12.41.0 or later of the Anthropic C# SDK. The header from the beta period, `files-api-2025-04-14`, is the one that older code should move off. A current call needs only the client and the method:

```csharp
AnthropicClient client = new();

using var download = await client.Files.Download("file_011CNha8iCJcU1wXNR6q4V8w");
```